**Turning the connection command into the tool-call command**

After confirming that your Claude Enterprise MCP tunnel connected, you can reuse most of that `kubectl` line to see a test tool call. Keep `kubectl -n mcp-tunnel logs -l app.kubernetes.io/component=gateway` along with `--prefix --tail=-1`. Swap the container from `tunnel-client` to `mcp-proxy`, append `--since=2m`, and search for different text:

```bash
kubectl -n mcp-tunnel logs -l app.kubernetes.io/component=gateway \
  -c mcp-proxy --prefix --tail=-1 --since=2m | grep "request completed"
```

Run it no later than 2 minutes after Claude makes the call.